**Q: I have an amino acid sequence from a project and no idea what it is. If I hand it to Claude with the mgdb plugin, what can I actually learn about it?**

You can start in two ways with mgdb, the metagenomic database plugin for Claude: look the protein up directly by its sequence, or match it to close known relatives. Once you have a protein, mgdb can show you five kinds of context: its family, its Pfam domains, the neighboring genes, the nearby DNA, and the samples it came from. The records are proteins from genomes and metagenomes in public sequence archives, and Claude reads them without being able to change them.